**Which parts of the financial close does BlackLine automate?**

BlackLine's Claude Marketplace listing names three activities outright: reconciliations, transaction matching and consolidation. It adds "other record-to-report activities" to that list, so the three named tasks are not presented as the full set. BlackLine says this automation accelerates the financial close, and it gives three intended results: less manual effort, faster resolution of exceptions, and better financial accuracy. The platform is an agentic finance and accounting product powered by Verity AI and Claude.